**Q: Which tool names does the Inkbox connector list for calls, and is there anything for channel status?**

The Claude marketplace page for the Inkbox plugin lists three call tools:

- `inkbox_call_get`
- `inkbox_call_transcript_list`
- `inkbox_calls_list`

It also lists `inkbox_channel_status_get` for channel status. Two of the call tools use the singular `call` in their names, while `inkbox_calls_list` uses the plural. All three are get or list operations, which matches the listing's statement that calls are read-only in Inkbox. The assistant can review the history and text transcripts of calls that already took place, but the connector cannot place, answer or end calls.